**Does Claude have to install software at the start of every desktop task?** *I pictured a bare machine where step one is always fetching a browser.*

That picture is off. Applications are one of the components of a computer use sandbox, and they're preinstalled Linux programs that Claude can use to complete tasks. Typical examples are Firefox, LibreOffice, text editors and file managers.

Take a request like "Save a picture of a cat to my desktop." With Firefox already present, Claude can request a click to open the browser and carry on from there. You build and control the environment for the computer use tool (`computer_toolset_20260801`), so the applications your tasks need should be part of it before the first request goes out.